**I remember a draft where an MCP server could offer a skill as a zip or tarball. What's the field for that now?**

There isn't one. Archive distribution is not part of the final SEP-2640, the Model Context Protocol (MCP) Skills Extension created on 2026-04-23.

Your memory of the draft is accurate. An earlier revision let a skill entry advertise pre-packed archives of the entire skill directory, in gzip-compressed tar and ZIP formats, as an alternative retrieval form alongside the skill's `uri`. The Core Maintainers removed archives during review, citing the attack surface of unpacking and the compatibility hazard of two retrieval forms. In the accepted design, each file in the skill directory is exposed as its own MCP resource, conventionally under `skill://`, and hosts read files individually with `resources/read`.